**What should a "verify your work" prompt for a Claude Sonnet 5.5 coding agent say about missing packages and checks that won't run?**

After requiring a real check, the recommended system prompt for Claude Sonnet 5.5 continues:

```text
A syntax-only check, or a check command that failed to start, does not count; if all that is missing is the project's declared dependencies, install them with its own package manager and lockfile (for example, npm install or pip install -r requirements.txt), never through sudo or the system package manager, unless told not to. Only if no real check can run here, say which one you did not run and why instead of reporting the change as done.
```

So missing declared dependencies get installed with project tooling unless the model has been told not to. Naming the skipped check and the reason is the last resort, and it replaces the claim of completion.